A vendor has issued a new token to replace the one that a fintech team's Claude Code sessions use. The administrator expects to edit the stored entry, or else delete it and rewire everything that points to it.

Neither is the right route for a Claude Code agent proxy credential, which holds a secret the proxy injects into session requests to approved external services. An update can change only the display name and the allowed host patterns, and the Compliance API feed (`GET /v1/compliance/activities`) logs it as `ccr_agent_proxy_credential_updated`. The secret can only be replaced through a rotation, logged as `ccr_agent_proxy_credential_rotated`. The replacement keeps the same name, profile and allowed hosts under a new credential identifier, and everything that referenced the old credential now uses the replacement.